**How should I lay out AWS accounts for zero data retention (ZDR) on Amazon Bedrock? We have eligible customers, ineligible customers and our own internal tools.**

Plan on at least two accounts. Once an account is opted in, ZDR covers everything it sends to the models in AWS's program. Put eligible end customers in that account. Ineligible end customers and your company's internal tools go in another account, which you leave opted out.

Two more points affect the choice. AWS's program might not include every model that your terms cover, so you check your models later in the setup, before setting the retention mode. And if an account already serves end customers with Enterprise Frontier Safeguards, choose a different one for ZDR.